**Q: Our server-managed settings allow external browsing in Claude Desktop, yet one laptop still has it blocked. Don't the server settings win?**

Not for four keys: `browserExternalPageTools`, `disableMobileSimulatorTools`, `disableBrowserExternalNavigation`, and `disableRemotePreviewScripts`. If one of them turns a feature off in a computer's highest-ranked MDM policy or managed settings file, the feature stays off on that computer, even when server-managed settings leave the key unset or allow the feature. To turn it back on, remove the value wherever you set it.

This behavior requires Claude Desktop v4.4212.0 or later for the first three keys. For `disableRemotePreviewScripts`, it requires v5.1231.0 or later for the Browser pane. Don't use a user-level `HKCU` registry value for this.